**I work on early drug programs and also follow trials. Which connections will the `start` skill in Anthropic's bio-research plugin check for that kind of work?**

Look at the group it calls "Drug Discovery & Clinical", which covers four MCP servers, the plugin's integrations with data sources and tools. On the discovery side there is a bioactive compound database, shown as the placeholder `~~chemical database`, and a drug target discovery platform, shown as `~~drug target database`. On the clinical side there is ClinicalTrials.gov, the clinical trial registry, and a clinical data platform (`~~clinical data platform`) for clinical trial site ranking and platform help. The skill has Claude report which of these are connected and which are not yet set up.